Oksana administers developer laptops at a logistics firm. Her team regenerates a static policy file by hand whenever the rules change, and she would rather have a program work out the policy when the tool launches.

Claude Code has a key for this: `policyHelper`. It runs an executable that computes managed settings at startup. Managed settings are the settings an organization deploys. Three sub-keys configure it:

- `policyHelper.path` names the helper executable that Claude Code runs.
- `policyHelper.refreshIntervalMs` re-runs the helper in the background on an interval.
- `policyHelper.timeoutMs` sets how long Claude Code waits for the helper.

All four keys are managed-only. Oksana has to deploy them through managed settings, because they don't belong in a developer's `~/.claude/settings.json` or in a repository's `.claude/settings.json` or `.claude/settings.local.json`.